**Decision guide: which document answers your Zoom Video SDK for Web question**

The `video-sdk/web` skill, part of the partner-built Zoom plugin for Claude in the `anthropics/knowledge-work-plugins` repository, has a quick reference that matches common developer questions about the Zoom Video SDK for Web to a document inside the skill. That SDK is Zoom's JavaScript library for custom browser video sessions.

| Situation | Document | Advice from the skill |
|---|---|---|
| Video is not showing | `examples/video-rendering.md` | Use `attachVideo()` and check events |
| `renderVideo()` doesn't work | `examples/video-rendering.md` | Use `attachVideo()` instead |
| You need to implement a feature | `concepts/sdk-architecture-pattern.md` | Start here |
| You need to reach a particular client | `concepts/singleton-hierarchy.md` | A 4-level navigation map of the SDK |
| You need to interpret an error code | `troubleshooting/common-issues.md` | Error code tables |

The first two rows lead to the same method. Since the skill treats `renderVideo()` as deprecated, its answer to a failing `renderVideo()` call is to replace it with `attachVideo()`. Missing video has a second thing to verify, though: the skill says the SDK is event-driven and that an app must listen for events such as `peer-video-state-change` to render participant videos.

If you are new to the SDK or unsure which row applies, begin with the third. The skill recommends reading the SDK Architecture Pattern before anything else, describes it as the key to the entire SDK, and names it as the starting point for implementing any feature.